A video studio discovers that its subtitle-timing agent has been allowed to contact a file-sharing site that nobody vetted. An engineer deletes the address from the configuration, reports the hole closed, and leaves six long rendering jobs running.

The report may be premature. When a Claude Managed Agents (beta) cloud environment is tightened, for example by removing an entry from `allowed_hosts`, a session that is already running can keep the old limits until it ends. A session is one run of the agent in the environment, so those six jobs might still reach the file-sharing site.

Completing the change takes two more actions: stop the sessions that were running before the edit, and start new sessions to replace them. The engineer stops all six jobs and relaunches them against the tightened environment.